**How registry-browser fetches indexes**

`registry-browser`, a skill in the Legal Builder Hub plugin of Anthropic's anthropics/claude-for-legal repository, tells Claude to gather an index from every watched registry, and the method depends on the registry's type. For a GitHub repo, Claude fetches the `skills/` directory listing and the frontmatter of each `SKILL.md`, which is the header block giving the skill's name and description. For a marketplace-style registry, Claude fetches the registry's own index.